# Glossary of Usage and Cost Analytics API terms

**Beta header.** The API is in beta, so `anthropic-beta: analytics-usage-cost-2026-08-24` accompanies every request, as does an `anthropic-version` header.

**Cost endpoint.** `GET /v1/organizations/analytics/cost`, which reports cost in USD.

**Usage endpoint.** `GET /v1/organizations/analytics/usage`, which reports counts of tokens and of requests.

**`data`.** The array in a usage response that holds the rows. The response's other top-level fields are `has_more`, `next_page` (a token such as `page_V2mQ4dkt9HcbX3pLr...`) and `data_refreshed_at` (a timestamp such as `2026-09-18T16:02:11Z`).

**`usage`.** The metrics object on each usage row. An example:

```json
"usage": {
  "uncached_input_tokens": 1284500,
  "cache_creation": {
    "ephemeral_1h_input_tokens": 0,
    "ephemeral_5m_input_tokens": 215300
  },
  "cache_read_input_tokens": 3200000,
  "output_tokens": 891000,
  "total_tokens": 5590800,
  "server_tool_use": {
    "web_search_requests": 12
  },
  "requests": 4210
}
```

**`limit`.** The page size. It is not a ceiling on results when you use the Anthropic SDK or the `ant` CLI, because both retrieve the remaining pages as you read. Both tools also send the two required headers.

**Ranking.** Ordering results by tokens, requests or cost to find top consumers. A cost ranking answers a question like "which API keys spend the most this month?"

**Time bucket.** A slice of the reporting range that is a day, an hour or a minute wide. Buckets turn results into time series for dashboards and finance reports. The parameter `time_bucket_width="1d"` selects daily ones.